**`get_alerts` with no active alerts**

`get_alerts`, a tool in the TypeScript weather server example for the Model Context Protocol (MCP), fetches weather alerts for a US state. When the state has none, the tool returns a normal result, not an error. The `content` field, which the model reads, says that there are no active alerts for that state code, and `structuredContent`, the JSON form for applications, holds an empty `alerts` list. In the code, `formatAlert` turns one alert into text:

```typescript
const text =
  alerts.length === 0
    ? `No active alerts for ${stateCode}.`
    : alerts.map(formatAlert).join("\n---\n");

return {
  content: [{ type: "text", text }],
  structuredContent: { alerts },
};
```